**The `*.` prefix in `allowed_hosts`**

`*.` at the start of an `allowed_hosts` entry is the one exception to exact matching in a Claude Managed Agents environment with `limited` networking. Every other entry matches a single exact host, as Anthropic described on October 7, 2026. Take this list:

```json
["example.com"]
```

It covers `example.com` alone, so a web tool whose `allowed_domains` contains `docs.example.com` has an entry that is not within `allowed_hosts`.